**Planning a session that works on an uploaded file**

Suppose an analyst wants a Claude Managed Agents agent to examine a spreadsheet export, with spending budgeted at $25.00. The application is written in C#, and Managed Agents is a beta feature. Working backward from the session request shows what has to be ready.

The request names an agent and an environment. Those references are IDs, and in code they come from the objects that `client.Beta.Agents.Create` and `client.Beta.Environments.Create` return. Both calls precede `client.Beta.Sessions.Create`.

The export has to be uploaded as well. Its metadata, called `meta` below, supplies the file's ID. A `BetaManagedAgentsFileResourceParams` entry in `Resources` tells the platform to mount that file in the session.

Spending is the third item to settle in advance. A budget can't be attached once the session has been created, so the figure has to be known when the request is built. It is expressed in cents, which turns $25.00 into `"2500"`.

```csharp
using Anthropic.Models.Beta.Sessions;

var session = await client.Beta.Sessions.Create(new()
{
    Agent = agent.ID,
    EnvironmentID = environment.ID,
    AsyncTools = new BetaManagedAgentsSessionAsyncToolsEnabledParams(),
    Budget = new() { MaxListCost = new() { Amount = "2500", Currency = "USD" } },
    Resources = [new BetaManagedAgentsFileResourceParams { FileID = meta.ID }],
});
```

The `AsyncTools` line enables async tools for this session. A job that has no uploaded file to work on omits the `Resources` line and keeps the rest unchanged.